**Briefing: what the Extract step of clinical-note-extract does**

*Subject.* clinical-note-extract is a skill in the healthcare plugin of Anthropic's anthropics/healthcare GitHub repository. Given clinical notes and a schema of variables, it returns one record per note. This briefing covers Step 2, Extract.

*Objective.* Every schema variable gets one entry, and any non-null value must rest on a verbatim span quoted from the note.

*Reading the note.* The skill directs Claude to read the full note once. Section headers, for example HPI, PMH, Medications or Assessment/Plan, are noted and later serve as hints for each entry's `location`. A note too long to hold reliably gets a statement to that effect in the output `flags` and is then handled one section at a time. Covering only part of a note without saying so is forbidden.

*Assertion status.* For findings, the skill records assertion on three independent axes, following the ConText/ShARe model: `presence`, `temporality` and `experiencer`. They are assigned by the rules in `references/assertion-classes.md`, and only under two conditions: the schema marks the field `finding: true`, and the note moves that particular axis off its default. Fields that are not findings carry none of the three.

*Handoff.* The finished record follows the output shape set out in rules.md. Fields declared `type: code` in the schema then go on to Step 3, code validation.